A browser extension that explains error messages gives each user a small daily allowance. Its developer wrote the meter so that whenever the first attempt on `claude-opus-5-5` is declined at no cost, the whole exchange is logged as zero, even though a second model then answered.

The meter is losing money. On the Claude API, sending a declined request to another model is called fallback, and that retry is a separate charge at the second model's prices. It is added to whatever the refusal cost:

total = refusal charge (if billed) + retry charge

An unbilled refusal sets only the first term to zero. The retry is still paid for. When the refusal is billed, for instance because it came partway through the response, the meter must deduct both amounts.